# How to Choose a Zoom App's Interface at Startup

Because a Zoom App can be loaded in several surfaces of the Zoom client, its startup code has to find out where it is. The partner-built Zoom plugin in Anthropic's knowledge-work-plugins repository gives a pattern for this with the Zoom Apps SDK.

1. Import `zoomSdk` from `@zoom/appssdk`.
2. Call `config()` with a list of capabilities and `version: '0.16'`.
3. Read `runningContext` from the response, which names the surface where the app is currently loaded.
4. Switch on that value and start the matching interface.

```javascript
import zoomSdk from '@zoom/appssdk';

async function init() {
  const config = await zoomSdk.config({
    capabilities: [
      'getMeetingContext', 'getUserContext', 'getRunningContext',
      'connect', 'postMessage', 'onConnect', 'onMessage',
      'shareApp', 'runRenderingContext'
    ],
    version: '0.16'
  });

  switch (config.runningContext) {
    case 'inMeeting':
    case 'inWebinar':
      initMeetingUI();
      break;
    case 'inMainClient':
      initDashboardUI();
      break;
    case 'inImmersive':
    case 'inCamera':
      initLayersUI();
      break;
    default:
      initFallbackUI();
  }
}
```

The switch names five of the eight contexts that the plugin lists. `inMeeting` (the meeting sidebar) and `inWebinar` (the webinar sidebar) share the meeting interface, and `inMainClient` (the main client panel) gets the dashboard.

`inImmersive` and `inCamera` share the Layers interface. These are the Layers API contexts, in which the app has taken over video rendering. `inImmersive`, reached after `runRenderingContext`, is a full-screen custom layout that takes the place of gallery view. `inCamera` is an overlay drawn on the user's camera feed.

Three contexts have no case of their own and reach `initFallbackUI()` through the default branch: `inCollaborate` (Collaborate mode, a shared state context), `inPhone` (the Zoom Phone call surface) and `inChat` (the Team Chat sidebar).